**Where paused Claude turns can and cannot be resumed**

An application that calls Claude through Converse on Amazon Bedrock (bedrock-runtime) cannot use resumable responses; InvokeModel is the only supported route there. AWS GovCloud is excluded too, for both Amazon Bedrock and Amazon Bedrock (bedrock-runtime). Apart from those restrictions, beta access covers Bedrock, Microsoft Foundry, Claude Platform on AWS, the Claude API itself, and the Google managed and Anthropic managed versions of Claude Models on Google Cloud. The feature with this availability is Resumable Messages.